**I always assumed that running Claude on AWS meant Bedrock. Is that the only upstream Claude apps gateway can use there?**

Amazon Bedrock is one of two Claude upstreams on AWS. Claude apps gateway also supports Claude Platform on AWS, which is the Claude API operated by Anthropic, with AWS authentication and billing through AWS Marketplace. You can configure it to replace Bedrock or run the two side by side, and it occupies the same position in the architecture that Bedrock does.

Three things change compared with the Bedrock-based AWS example: the upstream entry, the credentials, and the IAM permissions, since the example's versions are scoped to Bedrock. The Claude Platform on AWS upstream reference describes those differences. Everything else in the AWS example deployment carries over without changes.